About 30 seconds is how long one kind of tool call lasts before failing when Claude Desktop is disconnected from an SSH remote session. The Claude Code engine on the host makes the call, but it requires an answer from Claude Desktop. The calls with this timeout are those to tools from an MCP server that runs on the device, and managed MCP servers are among them.